# How to Make a Comps Spreadsheet Traceable

These steps follow the output checklist of the comps-analysis skill in Anthropic's financial-services GitHub repository. The skill directs Claude in building a comparable company analysis, a spreadsheet comparing peer companies, and lists what to verify before handing it over.

**Step 1: Separate inputs from calculations.** A hard-coded input is a value typed directly into a cell. Formulas should point at cells instead of containing such values, as in this ratio from the skill's formula guide:

```excel
=B7/C7                   // Simple ratio (Margin)
```

Color the two kinds of cell by convention, with blue for inputs and black for formulas.

**Step 2: Comment every input.** Each hard-coded cell needs a comment of one of two types. The first gives the exact data source with a citation. The second states a clear assumption and explains it.

**Step 3: Link to the evidence.** Add hyperlinks where they are relevant. The checklist names SEC EDGAR filings, Bloomberg pages and research reports as examples.

**Step 4: Keep the math simple and write the notes.** The skill ranks transparency above complexity, by which it means simple formulas that everyone understands. A notes section should say which metrics were picked and why, and it must also document sources and methodology.

**Step 5: Label the sheet.** State clearly whether figures are in millions or billions, and confirm that the date stamp, written "As of [Date]", is current.

**Step 6: Test the results.** Run sanity checks to see that margins are logical and multiples reasonable. Then audit the formulas until no #DIV/0!, #REF! or #N/A error remains.